The `type` value `found` in `purview_sensitivity_labels`, the Microsoft Purview label field on the Claude Compliance API's `claude_file_uploaded` activity, does not by itself mean that the file had a label. Only `found` together with an empty `labels` means that the file had no label. A rule that looks for labeled files must test the entries of `labels` and not only `type`. Treat any `type` that you do not recognize as an answer that is not known.